"Did the same software that made these designs also grade them?" asks a skeptical structural biologist on a review panel. Section 1 of the binder-gauntlet dossier template, "Binding evidence beyond the objective," addresses that question. Binder-gauntlet is the miniprotein binder design skill in Anthropic's life-sciences GitHub repository. The section includes a table setting the predictors used in design and scoring against the predictors used for checking. For each design it reports a summary of interface confidence per predictor × seed, DockQ / iRMSD to the designed pose (measures of how closely a predicted complex matches the intended one), and a consensus call. It also carries one sentence on independence, saying which of the checking models share training data or architecture with the design tools.